Before adding anything to the loop of a dependency-upgrade bot, its maintainer wants evidence. Engineers dislike the long gaps in which the bot edits and reads files without a word, but an extra prompt is only welcome if it works and doesn't raise the bill.

Anthropic tested this on Claude Opus 5.5. The technique was a reminder sent as a turn-scoped system message, which is a beta Claude API instruction that holds only until the next user message and is added after several tool-calling steps in which the user saw nothing. With the reminder, the share of coding tasks containing a long silent stretch fell by roughly half, and cost showed no measurable change.

Both results describe coding tasks on Claude Opus 5.5. To try the pattern, the maintainer sends the betas `thinking-display-updates-2026-08-18` and `mid-conversation-system-clear-at-2026-08-21`, and stops after two or three reminders if a turn remains quiet.